The exception for API keys in the Claude Console exists for two situations. One is a tool that can't send an access token. The other is an automated job that has to manage admins, meaning invite an admin, give a member the admin role, or change or remove an admin. With the exception on, API keys can perform sensitive Admin API actions that are otherwise closed to them, and so can a person who finds a leaked key. Turn off **Allow API keys to perform sensitive actions** as soon as nothing relies on it.